**`CLAUDE_CODE_ENABLE_GATEWAY_MODEL_DISCOVERY`**

`CLAUDE_CODE_ENABLE_GATEWAY_MODEL_DISCOVERY=1` opts Claude Code into gateway model discovery, in which the `/model` picker lists models from a gateway's `/v1/models` endpoint. Discovery applies when `ANTHROPIC_BASE_URL` points at an Anthropic-compatible gateway. The feature first appeared in version 2.1.126 (May 1, 2026) and ran automatically in versions 2.1.126 through 2.1.128. Version 2.1.129 (May 6, 2026) made it opt-in through this environment variable.

```
CLAUDE_CODE_ENABLE_GATEWAY_MODEL_DISCOVERY=1
```